**A chat app whose users upload many photos**

Keeping uploads under a limit by dropping old photos, shrinking stored ones or substituting placeholders edits the Claude API history, and documents are no different. Preserved thinking needs that history intact for replayed `thinking` blocks, so downscale files when they arrive. Where a cap on user turns must exist, strip deterministically down to the cap minus some headroom; every crossing still counts as an edit. The break is `media_stripped` (`blocks_removed` / `blocks_modified`), visible in a `prefix_diff.py` request diff as `content[j] (image) removed`.